Among the "Practical Checks" in "Web: Performance and CPU (Meeting SDK)", a reference in the Zoom plugin for Claude in Anthropic's knowledge-work-plugins repository, two concern rendering and layout. The first is to confirm that the meeting container is not constantly re-rendering, with React state loops around the Zoom root given as the example cause. The second is to check for global CSS resets that affect layout and trigger expensive reflows.